**Letting only certain people use Claude in one channel**

Choosing a handful of people who alone may call on Claude in a particular Slack channel isn't possible with Claude Tag. Control over who can invoke Claude works at the workspace level, not channel by channel. An Owner sets it under **Claude's access > Channels > Slack**, on the **Advanced** tab, in the **Access** group. The control there is the restriction toggle, which Team plans call **Restrict to your organization** and Enterprise plans call **Restrict to roles with Claude Tag access**.